**Manual versus automatic placement for Claude prompt caching in PHP: what are my options?**

The Anthropic PHP SDK gives you two. In the manual form, you choose the block and attach the cache marker, `cacheControl`, to it yourself. For a system prompt, that is the last text block in the `system:` array:

```php
system: [
    ['type' => 'text', 'text' => $longSystemPrompt, 'cacheControl' => ['type' => 'ephemeral']],
],
```

In the automatic form, you pass `cacheControl:` as a top-level argument to `$client->messages->create(...)`, alongside `model:`, `maxTokens:` and `messages:`. The marker is then placed on the last cacheable block of the request without you naming it. The manual form suits cases where a specific block should carry the marker, and the top-level argument suits cases where the last cacheable block is the one you want.